Claude Sonnet 5.5 has five breaking changes from Claude Sonnet 5. One is the 400 returned for `thinking: {type: "disabled"}`. The other four are these: forced `tool_choice` returns a 400; thinking blocks are tied to the model and the conversation; computer use on the Claude API and Google Cloud needs the `computer_toolset_20260801` toolset; and the advisor tool rejects Claude Opus 4.8, Claude Opus 4.7 and Claude Sonnet 5 as advisors.